**Reading the actual dynamic workflow: how, and does it cost anything?**

*Managed Agents. Need the workflow itself, not phase names. How? Free?*

Ask the agent that wrote it, and no, it isn't free. In Claude Managed Agents (beta), the dynamic workflow is what the agent writes to drive a workflow run, and no stream or endpoint delivers it. You get it by sending the session a `user.message` that asks the agent to print the workflow. The agent's reply is a paid turn in that session. If the session belongs to someone else, tell them about the cost and get their approval before sending, unless an approval they've already given covers it.

Wait until the work is done and no run remains open. Treat the printed text as the agent's own copy, and compare its phase names with the run's `workflow_run.created` event.